`diagnostics`, an object on a Messages request, is the opt-in for cache diagnostics on the Claude API. When the feature came out of beta on September 23, 2026, including this object was what a request needed in order to take part. The `cache-diagnosis-2026-04-07` beta header stopped being required on that date, and requests that continued to send it worked as they had before.